The `explanation` field of `span.outcome_evaluation_end` is where the grader's written feedback appears in Claude Managed Agents (beta), with text such as "All 12 criteria met: ...". The grader, which evaluates the agent's artifact against a rubric, does not expose its internal reasoning. While it runs, the `span.outcome_evaluation_ongoing` heartbeat shows only that it is working:

```json
{
  "type": "span.outcome_evaluation_ongoing",
  "id": "sevt_01ghi...",
  "outcome_id": "outc_01a...",
  "iteration": 0,
  "processed_at": "2026-03-25T14:02:10Z"
}
```